A Claude Code self-hosted runner clones a repository's `https://` URL, so a session fails to start when the git host asks for credentials the runner lacks. Two fixes exist: provide HTTPS credentials, or rewrite git URLs to clone over SSH when the host already holds an SSH key. Don't open a new session afterward; restart the runner and keep watching the failed one. After repeated failures, allow several minutes for `Picked up session` to appear in the log. The problem is recognizable by git's `could not read Username for` plus the host's URL. Self-hosted environments are a Team and Enterprise public beta.